**Q: I want users of my MCP server to pick exactly one color, seeing "Red" while my server gets a hex code. How do I write that?**

Use a single-select enum with titles in the `requestedSchema` of a form mode elicitation request, which is how a Model Context Protocol (MCP) server asks users for structured input. In the 2026-07-28 specification, a single-select enum has `"type": "string"`, and the titled version lists options under `oneOf`, pairing each `const` value with a `title`:

```json
{
  "type": "string",
  "title": "Color Selection",
  "oneOf": [
    { "const": "#FF0000", "title": "Red" },
    { "const": "#00FF00", "title": "Green" },
    { "const": "#0000FF", "title": "Blue" }
  ],
  "default": "#FF0000"
}
```

When you don't need separate titles, replace `oneOf` with a plain list such as `"enum": ["Red", "Green", "Blue"]`.